Knowing what runs and deciding what is allowed come first when an administrator has no clear plan for the servers that users install on their own machines. Gathering client configurations from the whole fleet covers the first need, and a brief list of approved servers covers the second. With this inventory and allowlist for local Model Context Protocol (MCP) servers in place, whatever lies outside the two gets the usual treatment for unapproved software.